On a sticky note beside her monitor, the developer of a laundromat payment app matches IDs like `sesn_abc123` to what each agent run was for. She would prefer that the run carry a readable name from the start. Claude Managed Agents accepts a `title` field when a session is created, for instance `"title": "Code review session"`. The label goes in the body of `POST /v1/sessions`, whereas the agent's own `name` is set on `POST /v1/agents`. A session can also be created with no `title` at all. With cURL, for an agent that already exists:

```bash
curl -X POST https://api.anthropic.com/v1/sessions \
  -H "Content-Type: application/json" \
  -H "x-api-key: $ANTHROPIC_API_KEY" \
  -H "anthropic-version: 2026-10-21" \
  -H "anthropic-beta: managed-agents-2026-04-01" \
  -d '{
    "agent": { "type": "agent", "id": "agent_abc123", "version": 1 },
    "environment_id": "env_abc123",
    "async_tools": { "type": "enabled" },
    "title": "Code review session"
  }'
```